# Incident review: an agent created without its generated settings

**What happened.** A job used `ant`, the Claude API command-line tool, to create an agent through the beta `beta:agents` commands. A slow script of ours, `build-body.sh`, wrote the JSON with the system prompt and tools:

```bash
./build-body.sh | ant beta:agents create \
  --name "Triage Agent" --model '{id: claude-opus-5-6}'
```

The request went out without the generated JSON, and no warning was printed.

**Cause.** `ant` reads a JSON or YAML request body from standard input, combines it with the flags (which take precedence on conflicts), and forwards every field, even nested fields that have no flag. A pipe, however, can deliver that document too late, in which case the CLI can send the request without it and stay silent.

**Fix.** Write the output to disk first, then redirect the file:

```bash
./build-body.sh > body.json
ant beta:agents create \
  --name "Triage Agent" --model '{id: claude-opus-5-6}' < body.json
```

**Two follow-ups from reading the generated JSON.**

1. The CLI treats a value such as `@./notes.txt` in a stdin document as a file reference. It opens the named file and puts the contents in the request. Any file that the user running the command can read may be named this way, so a stdin document deserves use only when its origin is as trusted as your own command line. We wrote `build-body.sh` ourselves and reviewed what it emits.
2. One string value began with a literal `@`. To send it as text, the character must be escaped according to the quoting inside the document, regardless of shell quoting. JSON strings are double-quoted, so the form is `"\\@username"`, and double-quoted YAML uses the same form. Single-quoted or unquoted YAML uses `\@username`.